When Priya, a technical writer, lists the available commands in Claude Code, her documentation shortcut appears with the opening sentence of its instructions, which tells her colleagues little about its job. She wants a proper label there.

The text in `/help` output comes from the `description` field in the slash command's YAML frontmatter, the metadata block at the top of the file. The field is an optional string that says what the command does. Priya left it out, so the default applied: the first line of the command prompt. Setting it replaces that fallback:

```yaml
description: Generate API documentation
```

The plugin-dev plugin's frontmatter reference recommends a maximum of about 60 characters so that the line displays well in `/help`. Her new label is comfortably within that length.